**`CLAUDE_CODE_DISABLE_UNKNOWN_MODEL_WINDOW_ENFORCEMENT=1`**

`CLAUDE_CODE_DISABLE_UNKNOWN_MODEL_WINDOW_ENFORCEMENT=1` changes when Claude Code compacts a conversation on a model ID that it doesn't recognize. With the variable set, compaction waits until the API rejects the conversation with a too-long error that Claude Code recognizes. The recovery depends on the wording of that error. If a gateway rewrites the error into wording that Claude Code doesn't recognize, Claude Code doesn't run the recovery.